To give single-quoted string literals their own color in a SQL preview, this replacement wraps each match in a `str` span:

```javascript
.replace(/'[^']*'/g, '<span class="str">$&</span>')
```

Keywords get a `kw` span through a pattern listing eight SQL terms between word boundaries:

```javascript
.replace(/\b(SELECT|FROM|WHERE|JOIN|ON|GROUP BY|ORDER BY|LIMIT)\b/g, '<span class="kw">$1</span>')
```

Both calls are steps in a chain applied to the SQL text before it is displayed. They appear in the example preview code of data-explorer, the template that Claude Code's Playground plugin offers for interactive HTML playgrounds about data and query building.